**Cmd+Esc no longer focuses Claude in VS Code on macOS**

*Q: Cmd+Esc used to jump me to Claude in VS Code. After a macOS update it brings up a game thing instead. Is the extension broken?*

A: The cause is macOS itself: recent macOS versions take Cmd+Esc for Game Overlay, which is what you're seeing. To give Mac users another way in, Claude Code 2.1.359 (January 5, 2027) added Ctrl+Esc in VS Code as a shortcut that focuses Claude on macOS. Press Control with Escape in place of Command with Escape. If Ctrl+Esc does nothing, check that Claude Code in your VS Code is at version 2.1.359 or later, since that release introduced the shortcut.